**Q: My MCP tool has to ask the user something before it can start a long job. Should I create the task first or ask first?**

Ask first. SEP-2663, the MCP Tasks Extension proposal created 2026-04-27, covers this combination of task creation with multi round-trip requests (MRTR), where the server replies with an `InputRequiredResult` to gather input from the client. Its example matches your case: a tool that needs elicitation over `InputRequiredResult` before it creates a task. Such servers SHOULD resolve every MRTR exchange synchronously and only then respond with `CreateTaskResult`, the response that hands the client a task handle.

The requirement level is SHOULD rather than MUST. SEP-2663 is Final and kept as a record of the design as accepted, so later changes are found in the current MCP specification.